**Two size habits for self-hosted agents**

Return only the information that the agent needs, and make sure that anything bulky fits the model's context window. Both habits matter when you run Claude Managed Agents on your own server. Ignoring the second can end a session, which is the danger with large documents and search results. Ignoring the first can silently lose content, because long text in a custom tool result is cut without any warning.